**Q: I teach nursing, and generic AI training never seems to fit my field. Is Claude Academy's Teaching AI Fluency all general advice, or does it deal with individual subjects?**

Discipline-level work is part of the course. Two of the learning outcomes of Teaching AI Fluency concern your own field. First, you learn to analyze AI's impact on curriculum, pedagogy and assessment in your discipline. Second, you learn to create discipline-specific applications of the 4Ds, meaning Delegation, Description, Discernment and Diligence from the 4D AI Fluency Framework. That second outcome is collaborative: you create the applications together with colleagues, which for you could mean fellow nursing instructors.